**Someone pasted an API key into our config months ago, and I suspect a typo. Where in Microsoft Foundry can I see the real key for our Claude deployment?**

Open the Foundry portal, go to **Build** > **Models**, select the deployment, and look at its **Details** tab. The API key is shown there. Put it side by side with the value in your config and replace yours if they differ. This comparison is the check to run whenever Claude in Microsoft Foundry rejects requests with `401 Unauthorized` or `Invalid API key`. If the application uses Microsoft Entra ID rather than a key, the same error calls for a look at the access token instead: it may be invalid or expired.